**A helper returns `bytes` and the Claude API request raises**

Suppose a helper function in a Python service builds a tracing value and returns it as `bytes`, and that value is attached to Claude API requests as a header. After the project upgrades from `anthropic` 0.x to 1.x, the code raises, because the SDK no longer accepts `bytes` there. Converting the value to a string resolves it, and the method to call is `.decode()`. The same edit applies to every `bytes` header value in the codebase.

```python
header_value = trace_value.decode()
```